Among the models available through the Claude API, Claude Haiku 5.5 is the one designed for high-volume, latency-sensitive work. Typical jobs include classification, routing, extraction, and subagent tasks, where one model handles pieces of work delegated within a larger agent system. Claude Haiku 5.5 supports adaptive thinking, in which the model determines when and how much to think, together with the `effort` parameter, an optional setting that trades response quality against speed and cost.